Viktor administers several development machines whose hostnames are long strings of letters and digits. His Claude Code sessions with Remote Control, the feature that lets a session also be controlled from claude.ai or the Claude app, get automatic names that start with those unreadable strings.

The cause is the default prefix. When no explicit name is set, Claude Code generates one that begins with the machine's hostname, such as `myhost-graceful-unicorn`. The `--remote-control-session-name-prefix <prefix>` flag sets a different prefix:

```bash
claude remote-control --remote-control-session-name-prefix dev-box
```

To avoid typing the flag each time, Viktor can set the `CLAUDE_REMOTE_CONTROL_SESSION_NAME_PREFIX` environment variable on each machine, which has the same effect. Either way, the prefix applies to auto-generated names only, so a session given an explicit name isn't affected.